**The "Choose what happens to your personal data" banner**

"Choose what happens to your personal data" is the title of the banner that Claude displays when a Claude Enterprise admin claims the email domain of a personal account, which means the account will close. It sits at the top of Claude, both on the web and in Claude Desktop. Clicking "See options" lets the user make a choice about their data. The banner shows in the personal account, and also in the organization if the user has already joined it.